**Q: Client-side vs. server-side fallback for refused Claude requests: what's the difference?**

Both retry a request on another model after a refusal, which is when a safety classifier on some Claude models declines it. They differ in who performs the retry.

Client-side fallback is a middleware in the Anthropic SDKs. You list the fallback models, and the middleware resends the refused request to them from your application.

Server-side fallback moves the job to the Claude API. The API retries the refused request on a fallback model within the same call, and your code receives one response.

Pick the SDK middleware when you want the retry in your client, and server-side fallback when you want a single call to cover it.